Owen writes a forecast server for a sailing club's assistant. He has been explaining the arguments in a paragraph of prose: a place is mandatory, the temperature scale is not, and only three scales are allowed.

The Model Context Protocol (MCP), version `2026-07-28`, gives each tool in a `tools/list` response an `inputSchema`, a JSON Schema that defines expected parameters and enables type validation. It is an object schema with `properties` and a `required` list. An example tool named `weather_current` uses this one:

```json
"inputSchema": {
  "type": "object",
  "properties": {
    "location": {
      "type": "string",
      "description": "City name, address, or coordinates (latitude,longitude)"
    },
    "units": {
      "type": "string",
      "enum": ["metric", "imperial", "kelvin"],
      "description": "Temperature units to use in response",
      "default": "metric"
    }
  },
  "required": ["location"]
}
```

`location` appears in `required`, so callers must supply it. `units` is absent from that list and therefore optional. Its `enum` limits it to three values, and its default is `"metric"`.